A grant-funded lab runs an agent that searches chemical databases through repeated tool calls. The researcher who maintains it has two wishes: no single call should ever run away, and the whole job should spread its work sensibly over a rough allowance. She tried to get both from one number.

The Claude API offers a separate control for each. `max_tokens` is the hard limit. It covers thinking (Claude's reasoning) and text together, and every request in a tool loop has its own, so it doesn't bound the job's total. Setting it too low cuts off the answer.

A task budget handles the pacing. It tells Claude how many tokens the agent loop has. Because it is a target and not a cap, it gives no guarantee about the total. She can cap each request with `max_tokens` and pace the job with a task budget.